**Q: Smallest possible web research agent in Python with the Claude Agent SDK?**

Call `query()`, allow the built-in `WebSearch` tool, and loop over the messages asynchronously:

```python
from claude_agent_sdk import ClaudeAgentOptions, query

messages = []
async for msg in query(
    prompt="Research the latest trends in AI agents and give me a brief summary.",
    options=ClaudeAgentOptions(
        model="claude-opus-5-5",
        allowed_tools=["WebSearch"],
        setting_sources=[],
    ),
):
    messages.append(msg)
```

You write no search logic. The agent chooses when to search, which queries to run and how to synthesize the results. `allowed_tools` lets it search without asking for approval, and `setting_sources=[]` stops the SDK from loading your user and project Claude Code settings, which it otherwise does since claude-agent-sdk 0.2. Each `query()` call is single-turn and keeps no conversation memory.